**What a Claude Code channel needs before Claude can reply**

Three needs must be met before Claude can respond through a channel, the research preview MCP server that pushes events into Claude Code. Claude Code has to find the tool, which the `tools: {}` capability handles. The tool needs a schema and sending code, which come from tool handlers. Claude needs to know when and how to call it, which the `instructions` string explains. Together they form the reply tool. The first and last sit in the TypeScript `Server` constructor:

```ts
const mcp = new Server(
  { name: 'webhook', version: '0.0.1' },
  {
    capabilities: { experimental: { 'claude/channel': {} }, tools: {} },
    instructions: 'Messages arrive as <channel source="webhook" chat_id="...">. Reply with the reply tool, passing the chat_id from the tag.',
  },
)
```